Pine Labs One, a connector that links Claude to a merchant's Pine Labs account, lists four tools whose names refer to transactions, settlements and payouts:

- `getLastTransactions`
- `getSettlementList`
- `getSettlementByUtr`
- `getPayoutSummary`

They match the connector's stated ability to let merchants view recent transactions, settlements and payouts. The connector does not initiate payments, refunds, payouts or transfers of funds.